# Code review: choosing a web search tool version per platform in Python

A service sends Messages API requests to Claude on three platforms. This helper picks the version for the `web_search` tool that the service adds to each request's `tools`:

```python
PLATFORMS = ["claude_api", "claude_platform_aws", "foundry_azure"]

def search_version(platform):
    return "web_search_20260209"
```

**Comment 1: the argument is ignored.** `web_search_20260209` adds dynamic filtering, in which Claude runs code to filter results before they reach the context window. Dynamic filtering requires Claude 4.6 or later models or Claude Mythos Preview. Microsoft Foundry (hosted on Azure) offers web search through the Messages API on all models, but only as the basic `web_search_20250305`, with no dynamic filtering. Claude Models on Google Cloud (Google managed) has the same limit.

```python
BASIC_ONLY = {"foundry_azure"}

def search_version(platform):
    if platform in BASIC_ONLY:
        return "web_search_20250305"
    return "web_search_20260209"
```

**Comment 2: keep the precise labels.** Similar names differ. Claude Models on Google Cloud (Anthropic managed) offers web search on all models through the Messages API and Managed Agents, as the Claude API and Claude Platform on AWS do. Microsoft Foundry (hosted on Anthropic) offers it on all models through the Messages API.

**Comment 3: the version affects data handling.** Web search on `/v1/messages` is eligible for zero data retention (ZDR, with restrictions for Covered Models) and HIPAA readiness. By default, though, `web_search_20260209` and later versions fall outside Legacy ZDR, EFS ZDR and HIPAA readiness because of dynamic filtering. Adding `"allowed_callers": ["direct"]` to the tool disables dynamic filtering.

**Comment 4: settings placement.** The caller should put `max_uses`, domain lists and `user_location` on the `web_search` tool entry itself.